**Q: I closed `zenith-dmca` a while ago. Since it's archived, I can create a new matter with the same name, can't I?**

Not through `new`. A slug is the short name of a matter in the matter-workspace skill of the ip-legal plugin (Anthropic's claude-for-legal repository). On `/ip-legal:matter-workspace new <slug>`, the skill tells Claude to check that the slug is not already present in either `matters/<slug>/` or `matters/_archived/<slug>/`. An archived matter therefore counts, and if the slug is reused, Claude is instructed to ask you to pick a different one. The replacement should follow the naming format, which is lowercase with hyphens, as in `acme-trademark-2026` or `novacorp-fto`.